Tokens for a ferry-timetable chatbot name one address as their issuer, yet the identity server publishes its metadata on a different host. The developer needs Claude API sign-in to work without changing what the tokens say.

Workload Identity Federation (WIF) handles this with the `discovery` mode of the issuer's `jwks` field. Anthropic finds the signature-verification keys in two steps. First it fetches `/.well-known/openid-configuration`, the OIDC discovery document, under a base address. Then it reads `jwks_uri` from that document and fetches the key set (JWKS) from there.

The base address is `issuer_url` unless `discovery_base` is set. That optional field exists for when the discovery URL differs from `issuer_url`, so the ferry team points it at the metadata host:

```json
{ "type": "discovery", "discovery_base": "https://..." }
```

An issuer whose discovery document lives under its own `issuer_url` can leave `discovery_base` out.